**How a helper knows whether it may open a browser**

Claude Desktop on 3P calls its credential helper (your token-printing executable) in five situations. A present user starts a session and may sign in interactively (`interactive`). A credential expires while the user waits on a turn, which favors a silent refresh (`mid-session-refresh`). A scheduled task begins unattended (`scheduled-task`). The configuration window tests the connection (`setup-test`). A probe or health check runs (`background`). To decide whether a browser or device-code prompt is suitable, the script reads the situation from a variable set on each invocation, `CLAUDE_HELPER_CONTEXT`.